The Summ connector, which links an AI assistant to an account at the crypto tax service Summ, supports searching and filtering transactions. Its Claude marketplace listing says the search reaches across every connected source, exchange and chain. After connecting the account, the user asks the assistant for the search or filter in plain language.